**`input_preview` in a Claude Code permission request**

`input_preview` holds the tool's arguments in the `notifications/claude/channel/permission_request` notification that Claude Code sends to a channel, an MCP server relaying approval prompts. The value is JSON-shaped display text, keyed per top-level field. For Bash it contains the command, and for Write it contains the file path and the content. The server decides what to show and can omit the field if it has room for only a one-line message. Channels are in research preview.